Following Anthropic's Okta example line by line, a campsite-booking developer still cannot get his trial run going. His availability-email writer posts the `client_credentials` grant, a scope and a signed client assertion to Okta's `/v1/token` endpoint, intending to exchange the resulting JWT for a short-lived Claude API access token through Workload Identity Federation.

One setting worth inspecting sits on the Okta service application itself: the Demonstrating Proof of Possession (DPoP) requirement. For Anthropic's example to work, that requirement might need to be disabled on the application.

That advice is about getting the example running. When the email writer goes to production, its setup must still meet his organization's security requirements, so he checks the DPoP decision against them before release.